The Compliance API and the Claude Enterprise Analytics API serve separate needs. The Compliance API is where an organization gets audit and compliance data; it must be set up, and that data uses its own key types. The Claude Enterprise Analytics API reports engagement and adoption for Claude Enterprise organizations, covering user activity, active-user summaries, and project, skill, and connector usage. Its credential is an Analytics API key that the primary owner creates on the API settings page in claude.ai.